A backend engineer named Tobiasz is writing a helper that measures prompt size for his team's Claude deployment on Google Cloud (Google managed). The URL contains `publishers/anthropic/models/`, so he assumes the model name belongs right after it and builds a template to insert it there.

That slot holds something else when he calls Claude's Token Count API (beta reference), which counts a Message's tokens without creating the Message. The path segment is the fixed name `count-tokens:rawPredict`. The Claude model to count for travels in the JSON body, in the `model` field:

```
URL:  .../locations/global/publishers/anthropic/models/count-tokens:rawPredict
Body: {"anthropic_version": "2026-10-21", "model": "claude-opus-5-5", "messages": [{"content": "Hello, world", "role": "user"}]}
```

Tobiasz can therefore keep one constant URL in his helper and pass `claude-opus-5-5` as a body value.